Mateo works in a deeply nested monorepo on Linux and wants git hooks several folders down to be as safe from a restricted agent as those at the top.

Anthropic Sandbox Runtime (srt) uses `ripgrep` to scan subdirectories of allowed write paths for dangerous files, 3 levels deep by default for performance. At that default it finds a file down to `a/b/.bashrc`, but a dangerous directory, or a repository's hooks and config, only one level higher: `a/.vscode`, `a/.claude/commands`, `a/.git/hooks`.

The top-level setting `mandatoryDenySearchDepth` changes the reach:

```json
{
  "mandatoryDenySearchDepth": 5,
  "filesystem": {
    "allowWrite": ["."]
  }
}
```

It accepts `1` to `10`. Higher values protect more and run slower. Files in the working directory itself, depth 0, are always protected whatever the value.